Outputs as long as 300k tokens are possible through the Message Batches API on certain Claude models, as a beta. Of the four latest models, only Claude Haiku 5.5 is listed as supported; Claude Sonnet 5.6, Claude Opus 5.6 and Claude Fable 5.2 are absent. The other supported models are Claude Sonnet 4.6, Sonnet 5 and Sonnet 5.5, and Claude Opus 4.6, Opus 4.7, Opus 4.8, Opus 5 and Opus 5.5. The beta header that enables it is `output-300k-2026-03-24`.